404 `not_found_error` from the Claude API applies to three situations: the endpoint is unknown, the model is not found, or the model is not available to the caller's organization. A 404 that concerns a model therefore does not prove that the model ID is wrong, since a real model outside the organization's access gives the same code. The error is not retryable.